A game studio's localization pipeline uses Claude Mythos 5.2 as a coordinator that hands chapters to sub-agents. The storage layer saves only user and assistant turns. Instructions added mid-run, such as a changed glossary term, are treated as temporary and never written to disk. After a resume, the sub-agents lose their earlier reasoning or their requests fail.

Those instructions were sent as mid-conversation system messages in the Claude API:

```json
{"role": "system", "content": "Glossary update: translate 'guild' as 'gremio'."}
```

Claude Mythos 5.2 has preserved thinking, where each `thinking` block is checked against every message that came before it, and a `role: "system"` message is part of that record. Leaving one out on replay is an edit. The storage layer has to persist every mid-conversation system message with the transcript and replay it on later requests. That applies to the sub-agents' own transcripts as well as the coordinator's.